Suppose a developer places a Claude Opus 5.5 coding score from Anthropic's cost measurements beside the one in the model's system card, or beside a public leaderboard entry. Neither comparison is valid. The system card's runs used `max` effort and other problems. The cost measurements used a selection made to fit Anthropic's evaluation harness: the 482-problem SWE-bench Pro subset, reduced to 478 problems for the runs of Claude Opus 5.5 and Claude Sonnet 5.5.